**Planning a workload around a million tokens**

One million tokens is the ceiling to plan against when sizing long-context work for Claude Opus 5. It is also what the model offers by default, so the default window and the largest window are the same 1M tokens. Filling more of that space does not change how dependably the model works, since Claude Opus 5 keeps its reasoning, its tool calling and its adherence to instructions consistent across the entire window.